Six tools make up the set that one support ticket plugin in the Claude marketplace gives to Claude. For conversations there are `list_conversations` and `get_conversation_by_id`, and for custom fields there are `list_custom_fields` and `get_custom_field`. The remaining two are `get_current_user` and `get_time_series_analytics`. All six belong to Unthread, whose listing carries the tagline "Manage and automate your support tickets".